**`chats_count` and sessions started on a user's behalf**

`chats_count` on a project in Claude's new projects experience leaves out sessions that one of the project's own sessions starts for a user. The Claude Compliance API's `project_ids[]` filter on `GET /v1/compliance/apps/sessions/remote` (Claude Enterprise) doesn't return them either. The stated exception for the filter is threads that run on a user's machine. Neither the count nor the filtered list, then, reflects the other sessions launched this way.